On launch, a Java flashcard maker for nursing students prints a banner naming the server it will call for Claude. The build now stops at that line because the method it uses to fetch the address can't be found.

The banner calls `getBaseUrl()` on `AnthropicBackend`. That getter is removed in the Claude API Java SDK release for API version `2026-10-21`, and `baseUrl()` is the method to call in its place:

```java
// v2
String url = backend.getBaseUrl();

// Release for 2026-10-21
String url = backend.baseUrl();
```

Both return the same value on `AnthropicBackend`, so the fix is a rename and the banner text stays as it was. While making the edit, search for `getBaseUrl()` on `FoundryBackend` as well: it is removed there too, and its replacement `baseUrl()` returns the URL that requests go to, ending in `/anthropic`.